`screenshot-ab-test`, one of six skills in the AppScreens plugin for Claude, plans and sets up A/B tests and campaign pages for app store screenshots. An A/B test compares a variant with the existing version, and this skill chooses the one change to test and then builds that variant. With AppScreens connected, it can also create an Apple product page optimization test.